`requestMediaDevicePermission` and `requestMediaDevices` are the two calls in the permissions-and-devices step of the Zoom Probe SDK. The probe-sdk skill in the Zoom plugin for Claude lists this as the second lifecycle step, after initialization and before targeted diagnostics. The permission call is shown with both `audio` and `video` set to `true`, and the devices call takes no arguments.

```js
requestMediaDevicePermission({ audio: true, video: true })
requestMediaDevices()
```